Does running searches in bulk change what they cost on Claude Platform? It does not, since a web search call is priced identically whether it comes from a batch or from an ordinary Messages API request. What bulk use can change is completion time. Search capacity is shared, so search requests from batches are throttled per organization, and a big job that triggers many lookups might take longer to complete. Both points describe the web search tool when it is included in the Message Batches API.